**True or false: five claims about self-hosted Claude Managed Agents sign-in**

On a self-hosted Claude Managed Agents server, single sign-on lets callers use tokens from an OpenID Connect (OIDC) identity provider, described by an entry under `auth.issuers` in the settings file. Test yourself on these statements.

**"A team without access asks its Anthropic account team."** True. That is the route for requesting self-hosted Claude Managed Agents.

**"The issuer's `name` is only a log label, so renaming it is harmless."** False. It does label the issuer in log lines, but the server also records it as part of each resource's creator. Leave it unchanged once people have created resources.

**"At sign-in, `401` and `403` mean the same thing."** False. A `401` says the token failed a check, and the log line containing `oidc token` gives the reason. A `403` logged with `token holds no role` says the token's groups matched no `roles` entry.

**"A `developer` can tell that a colleague's session exists by requesting its ID."** False. For the `developer` and `user` roles, someone else's resource is missing from lists, and asking for its ID gets the response that an unknown ID would get. The same holds for anything created with the server API key, the server's shared key, before single sign-on was enabled. Neither role can share a resource with a caller or a group.

**"A wildcard is a convenient way to grant `admin`."** False. Use exact group names for that role. Administrators can start sessions that use any user's vault, so the role belongs only to groups that you trust with every user's MCP tokens.